**What Claude Duet uses at checkout**

When a user approves an order of printer ink in Claude Duet, the card used at checkout is limited to that merchant and that amount, and it can't be used for any other purchase. Payments through Link, the wallet from Stripe, all work this way: each one is made with a one-time card. The feature is part of the Claude Duet research preview, open to US Pro and Max users with a US payment method.